**Q: My runbook says: apply Terraform, then tell the Admin API about the new Cloud Storage bucket, done. Is that right for Enterprise Frontier Safeguards storage?**

The order is off, and a step is missing. For customer-owned storage on Google Cloud Storage in Enterprise Frontier Safeguards (beta), the Admin API route runs like this:

1. Register the bucket with the Admin API.
2. Create the bucket with a Terraform file that you get from the Claude Console.
3. Activate the bucket with the Admin API.

Registration therefore comes before the bucket is created, and activation comes last. The Terraform file still comes from the Claude Console on this route. If you skip the API and use the Claude Console route, you create the bucket with Terraform and then connect it in the Console.